**Which record to send when a federated gateway problem persists**

Each connection type in Claude Tag federated agent access has its own record that Anthropic asks for once the troubleshooting entries haven't solved a problem. AWS roles call for a CloudTrail event and Google Cloud identities for an audit log entry. If the failing connection is a gateway, the record to give your Anthropic account team is the relevant line from the gateway's log. Check that the line holds no token before sharing it, since a token must never be sent.